**Add or Add connector: the Owner's clicks**

**Add** or **Add connector**, under **Organization settings > Connectors** in claude.ai, starts a connector for a server behind a Claude Enterprise MCP tunnel. The Owner selects the custom connector option and picks **Web** if the dialog asks for a type. They enter the URL, check or enter the name, choose the authentication settings, keep **Tunnel OAuth configuration** off, and click **Add**. A different procedure replaces these steps in some cases where the OAuth authorization server is inside your network or its source-IP allowlist blocks Anthropic.